`high` is the default effort level on the Claude API for Claude Sonnet 5.5, effort being the main control for how much the model thinks. It is the place to start unless the workload is agentic or latency-sensitive. Agentic coding and multistep tool use should begin at `medium` for well-specified tasks and move to `high` for harder or longer ones. Chat and other latency-sensitive work should begin at `medium` or `low`, since higher effort delays the start of the reply. Raise effort if quality needs it.